Claude Code Action follows a set sequence once it has been triggered on GitHub. It gathers context by analyzing the PR or issue, the comments and the code changes. It then either answers questions or implements changes. For branch management, it creates new PRs for human authors and pushes directly for Claude's own PRs. It posts updates at every step to keep the user informed.